**No seats left, though hardly anyone is logged in**

Leila, the IT director of an engineering firm, fixed the OneLogin email mapping for her Claude Enterprise organization and completed the full sync. New logins now fail with an out-of-seats error, although most of her staff have never got in.

The likely cause is ghost accounts: accounts that SCIM originally provisioned with the wrong email. They may remain in the organization after the mapping fix, occupying seats that can never be used. If they occupy all contracted seats, new logins fail with an out-of-seats error even though the mapping is correct. Leila contacts Anthropic Support to have the ghost accounts deprovisioned. After they are removed, people with the corrected email may need to be re-invited or re-provisioned. The same cleanup applies to Console organizations using SCIM provisioning, which is how OneLogin creates seats in Claude.